**Q: Could someone show me a full curl command that turns on my own encryption key for US traffic on a Claude user profile? I learn best from something I can copy.**

This call to the Claude API's beta endpoint Update Google-Managed Data Controls enables `cmek`, the customer-managed encryption key control for Claude on Google Cloud's Agent Platform, and sets the key for region `us`:

```bash
curl https://api.anthropic.com/v1/user_profiles/$USER_PROFILE_ID/providers/google/data_controls \
    -H 'Content-Type: application/json' \
    -H 'anthropic-version: 2026-10-21' \
    -H 'anthropic-beta: user-profiles-2026-09-04,google-managed-data-controls-2026-09-01' \
    -H "Authorization: Bearer $ANTHROPIC_API_KEY" \
    -d '{"cmek": {"type": "enabled", "external_key_ids": {"us": "ekey_01SDCCSbTxrXDpWc1phhtcfK"}}}'
```

Set `USER_PROFILE_ID` to the profile's `uprof_...` ID and swap in your own External Key ID (`ekey_...`). The storage control and other regions' keys stay as they are.